A wash-sale check reaches only as far as the data collected for it. If holdings and tax-lot detail were gathered for some of a household's accounts but not others, Claude is to coordinate across the ones it has and tell the advisor that coverage was incomplete. That instruction sits in Step 4 of the portfolio-rebalance-review skill, which ships in the Claude for Financial Advisors plugin from Anthropic.